A researcher has an agent with a pile of past conversations behind it, some held before it kept any notes. She would like what was said in them boiled down into something the agent can draw on later.

Anthropic's "Agents that remember" workshop (Code with Claude 2026) introduces Dreaming for this purpose in Claude Managed Agents. Dreaming is a batch job. It reads an existing memory store, which is the persistent store an agent uses across sessions, together with past session transcripts. It runs a model over them and writes distilled memories into a new memory store.

The workshop describes the result as turning raw conversation history into structured recall, so that the agent improves from its own transcripts. A dream is started with `ant beta:dreams create` or from the dreams page in the Console. The workshop's setup requires that the organization be opted into the research preview.